A platform engineer has inherited a Terraform project for her company's Claude Managed Agents setup, and she wants to see which credentials are stored in one particular vault without managing them. The Anthropic Terraform provider, which is in public beta, has a data source for this: `anthropic_beta_vault_credentials` lists the credentials that belong to a vault. It needs only one argument, `vault_id`, a String that identifies the vault to list credentials for. Every other argument is optional. The provider's official source address is `anthropics/anthropic`, and `terraform init` installs it from the Terraform Registry.

```hcl
terraform {
  required_providers {
    anthropic = {
      source = "anthropics/anthropic"
    }
  }
}

variable "vault_id" {
  type = string
}

data "anthropic_beta_vault_credentials" "all" {
  vault_id = var.vault_id
}
```